**Q: I've set up a few Claude plugins before, and I assumed the Validity Engage one exposes a single catch-all query tool. Is there anything more to it?**

There is more. The Validity Engage plugin for Claude provides five tools, listed under these exact names:

- `ask_ValidityEngage`
- `engage_suggestions`
- `get_user_profile`
- `get_weekly_trends`
- `show_email_preview`

Note the capitalization if you refer to them by name: `ask_ValidityEngage` has a capital V and E, while the other four are entirely lowercase with underscores. All five belong to a plugin that is read-only and that retrieves Inbox placement, Deliverability, and Competitor Intelligence & Inspiration data from Validity Engage. The plugin does not currently support Pre-send QA.